**Success status recorded, output incomplete**

Monitoring that counts every 200 from the Claude API as a success can miss failures in streamed calls. Over server-sent events (SSE), the 200 may already have been returned when an error occurs, and status-based error handling won't detect it. The SDK's automatic retries don't cover it either. These mid-stream errors are reported as error events, which the application needs to handle while reading the stream.